Having just linked her account, a mobile app developer is looking at an empty prompt in Claude Code and isn't sure how to phrase a first request about her hosted projects. She wants a few lines that she can type as written.

The marketplace listing for the GitHub plugin for Claude Code suggests several, all in everyday English:

```
Review the latest PR on my project
Show me failed GitHub Actions runs
Search for repositories about machine learning
List open issues assigned to me
```

Each one uses a different capability of the plugin. The first asks for a review of a pull request (PR), the second checks GitHub Actions workflows, the third searches repositories and the fourth lists issues. Plain wording is enough because the GitHub plugin handles authentication and API calls automatically once the GitHub account is connected.